Claude Haiku 4.5 (`claude-haiku-4-5-20251001`) accepts the `code_execution_20260120` and `code_execution_20260521` tool types in Claude API requests. It does not get the features that those versions add. Programmatic tool calling, where sandbox code calls the request's other tools, isn't available on this model, and neither is the REPL state persistence that depends on it. On Claude Haiku 4.5, both newer versions therefore behave like `code_execution_20250825`, which provides Bash commands and file operations.